**Letting a department head run reports without admin rights**

Suppose a sales lead on a Claude Enterprise plan needs to analyze the team's Claude usage but shouldn't become an admin. The organization can delegate smart reports access to that lead instead. Granting it takes a Primary Owner, an Owner, or someone with a custom role that combines two permissions, Analytics and Identity & Access. A custom role with only one of those permissions isn't enough to delegate.